**Filling a design with lifelike or real data**

Placeholder content in a Sketch design can be replaced with lifelike data, and real data sets can be pulled in as well. Claude does this at the user's request, according to the Sketch listing on the Claude marketplace. The connection that enables it is Sketch's MCP server, which the user starts from the command bar in Sketch while a document is open.